A hobbyist named Tomás is making a recipe and meal-planning assistant with the Claude API. On a forum he sees a link to a hosted server that promises grocery-related tools Claude can use. He knows nothing about who runs it, and he is tempted to plug it in to see what happens.

What he found is a remote MCP server, meaning a server that offers remote access to services and tools through the MCP protocol. Claude connects to such servers through the Anthropic MCP connector API. Users should connect only to remote MCP servers they trust.

Two reviews come before any connection: the server's security practices and the server's terms. Tomás should read both and then decide whether he trusts it. The same check applies to each server, including the third-party examples Anthropic lists, which Anthropic does not own, operate or endorse.